Truncated and declined replies affect the stored conversation differently in the Python chatbot from the 2026-07-28 Model Context Protocol (MCP) client tutorial. When Claude's reply runs out of room, the user still sees what was written plus a cut-off notice, but that partial reply is never appended to `self.messages`. When Claude declines, the user is told so, and the query itself is dropped so that a follow-up doesn't send it again. The Messages API signals the first case with `stop_reason` `max_tokens` and the second with `stop_reason` `refusal`.

```python
# refusal
del self.messages[history_length:]  # history_length: size before the query
final_text.append("[The model declined to answer; the query is not kept in history]")

# max_tokens
final_text.append("[Reply cut off at the max_tokens limit]")
```